A student wanted Claude Code to list directories without asking, and tacked a stray note onto the end of the rule in the project's `.claude/settings.json`:

```json
{
  "permissions": {
    "allow": ["Bash(ls) x"]
  }
}
```

The rule never took effect, because it is malformed and Claude Code skips it. A permission rule names a tool and what it may do, in one of two shapes: `Tool` or `Tool(content)`. A rule with content must end at the closing ")", so the trailing ` x` breaks it. Parentheses inside the content are treated as literal characters.

Removing the extra text fixes it:

```json
{
  "permissions": {
    "allow": ["Bash(ls)"]
  }
}
```

A malformed rule produces a Settings Warning, so the rest of the file stayed in effect throughout. `claude doctor` lists rejected entries like this one.